While reviewing a pull request for a ski resort's snow-report generator, a developer notices that the shared function for calling Claude sends the API key and nothing else alongside the body. Two more headers belong on a cURL request to the Claude Messages API. One is the version header, `anthropic-version: 2026-10-21`. The other is `Content-Type: application/json`, which declares that the request body is JSON. With both added next to `x-api-key`, the call reads:

```bash
curl https://api.anthropic.com/v1/messages \
  -H "Content-Type: application/json" \
  -H "x-api-key: $ANTHROPIC_API_KEY" \
  -H "anthropic-version: 2026-10-21" \
  -d '{"model":"claude-opus-5-6","max_tokens":16000,"messages":[{"role":"user","content":"Write a morning snow report: 20 cm fresh, sunny."}]}'
```

The date-shaped version value goes in its header, while the model name, `claude-opus-5-6` here, goes in the JSON body. The same three headers serve a streaming request that adds `"stream": true`, so one shared function can set them for both kinds of call.